A freelance translator who occasionally makes her own slides is tired of signing up for services. Before she tries a design tool with her AI agent, she has two questions: where does it run, and does she have to register for anything?

The Claude marketplace listing for the CoDesign plugin answers both in one sentence: "Runs on your machine, no account." CoDesign is a design engine that lets agents such as Claude Code, Codex and PI produce editable designs. The listing repeats the first point under "What's included," where the component named Codesign is marked "Runs on your computer." By the listing's description, then, the plugin operates on the translator's own machine, and using it does not require her to create an account.